**Q: Is there any downside to the one-profile-for-everyone option on a non-promptable EFS offering? It looks like pure convenience.**

There is one, and it's shared risk. On Claude Platform, a non-promptable offering with Enterprise Frontier Safeguards (EFS) can cover its end customers (your own customers) with a single user profile marked as non-promptable. If that user profile is restricted or banned, the action affects every end customer it covers. With sixty customers under the profile, all sixty are affected.

"Everyone" also overstates it slightly. End customers who store their own safety data and review their own Safety Cases must be eligible, and each of them needs a separate user profile. Traffic from a promptable offering can't go under the shared profile at all.